**`Anthropic\Foundry\Client::withCredentials()`**

`Anthropic\Foundry\Client::withCredentials()` is the call that creates a Microsoft Foundry client in the Anthropic PHP SDK. The class part, `Anthropic\Foundry\Client`, identifies the platform on which Claude is reached. The method part, `withCredentials()`, is a static constructor, so it is invoked on the class with `::`. The same method name also exists on `Anthropic\Bedrock\Client` for Amazon Bedrock (`bedrock-runtime`), which is a different class for a different platform.